Keeping a weekly metrics readout consistent across several product managers calls for everyone to use the same metric definitions, try segments in the same order, and write in the same narrative format. In Claude Cowork, those three things travel inside a skill that one person has tailored. Sharing that customized `/metrics-review` skill with the team lets each PM explain a metric's movement in a common structure.